The refund approval prompt, the confirmation shown to a business owner before money is returned, is skipped in the ticket-deflector skill's refund-denial example from Anthropic's Small Business plugin. No refund is being issued in that scenario, so no prompt appears. The example states the rule directly: "Never show a refund confirmation for a declined request; it invites an accidental yes." After the owner approves the draft, the workflow moves on to sending the reply and logging the note.